An operations executive at a multinational manufacturer sits through a third planning call about an upcoming approval call for a single campaign. He asks himself whether anyone expects these layers of sign-off, and the fixed rulebook behind them, to go away.

The founders of brand.ai, which builds its platform on Claude, expect exactly that, according to Anthropic's case study. Co-founder Michael Carter said enterprises "waste countless hours in meetings about meetings, buried under layers of brand bureaucracy," and predicted that AI tools will eliminate that overhead, freeing teams to build stronger brands. Co-founder Chelsey Susin Kantor stated the goal: "We want to build something that makes traditional brand books obsolete." She described a dynamic system where brands can grow and adapt while staying true to their core identity. These statements are brand.ai's vision and prediction, not reported results.